When no cost limit per task has been named for a Claude API workload, and nobody has asked for speed at any price, a latency change that adds cost is normally left unmeasured. It still receives a price and a description, labeled "not tried: above your cost limit". The exception is a pairing that could stay within the limit. This is how a measured latency search, which weighs many changes against each other on an eval, handles what it calls paid levers.